**Five mistaken assumptions about Claude Managed Agents**

Claude Managed Agents is in beta and uses the header `anthropic-beta: managed-agents-2026-04-01`. Each belief below is wrong, and the correction follows it.

*"Archiving an environment is a pause."* ArchiveEnvironment (`POST /v1/environments/{environment_id}/archive`) cannot be reversed, because no unarchive call exists. The environment turns read-only. Sessions that already use it carry on, and new sessions cannot reference it.

*"Any resource can be attached whenever it is needed."* A resource is an item attached to a session, and timing depends on its type. `POST /v1/sessions/{session_id}/resources` adds a `file` or a `github_repository` to an existing session, outside self-hosted environments. A `memory_store` must be given when the session is created.

*"A self-hosted environment accepts the same resources as any other."* It accepts only `memory_store`, supplied at session creation. An attempt to attach a `file` or a `github_repository` there is rejected.

*"The SDK attaches a resource with `create`."* The method behind AddResource is `add`. Python and TypeScript spell it `client.beta.sessions.resources.add`, and Go spells it `client.Beta.Sessions.Resources.Add`.

*"An SDK method name can be turned into a URL segment by segment."* Session threads, the per-subagent event streams of a multiagent session, show otherwise. The streaming method is `client.beta.sessions.threads.events.stream` in Python and TypeScript and `client.Beta.Sessions.Threads.Events.StreamEvents` in Go. The SSE (server-sent events) endpoint it calls, StreamThreadEvents, is `GET /v1/sessions/{session_id}/threads/{thread_id}/stream`, which contains no `events` segment.